An engineer packaging a form-filling bot for a freight broker writes one Dockerfile that holds both Chromium and the Python script calling the Claude API. One image is simpler to deploy, and he wonders whether it matters.

It does. With the browser toolset in the Claude Python and TypeScript SDKs (beta), the code that calls the API belongs outside the browser's container, since that code holds the API key and the conversation. He should split the image in two.

The split has a consequence. The toolset executes in the process of the API-calling code, whether the tool runner drives the agentic loop or his own code uses `tool_result` (`toolResult` in TypeScript). The browser therefore no longer has a filesystem in common with the toolset. He must handle it as a remote browser, which means the SDK's shipped path checks for uploads and downloads don't protect it.